Versioned files, live dashboards and interactive tools are the three things that an AI agent's output can become in Gumloop, according to the platform's Claude Marketplace listing. The feature that makes this conversion is named Artifacts. Gumloop's listing describes it in a single line: "Turn agent output into versioned files, live dashboards, and interactive tools."